`createHeaderBanner`, a component function in the S&P Global tear-sheet skill, returns an array of two docx elements: a banner paragraph and a key-value table. The banner prints the company name left-aligned in bold white text at size 36, which is 18pt because docx-js sizes are half-points. Its background is the PRIMARY color 1F3864, applied with `ShadingType.CLEAR`, and spacing after is 0.

```javascript
const banner = new Paragraph({
  children: [
    new TextRun({
      text: companyName,
      bold: true,
      size: 36, // 18pt
      color: COLORS.HEADER_TEXT,
      font: FONT,
    }),
  ],
  shading: { type: ShadingType.CLEAR, color: "auto", fill: COLORS.PRIMARY },
  spacing: { after: 0 },
  alignment: AlignmentType.LEFT,
});
```